**Q: I came across something called Ample Computer in the Claude marketplace. What does it actually do?**

Ample Computer is a plugin listed in the Claude marketplace at claude.com/marketplace/plugins/ample-computer. Its listing describes it as "Website and app hosting that Claude runs for you." Once the plugin is added, Claude can deploy websites, web apps and APIs and publish them online with a live URL. Claude can also add the supporting pieces an app may need, namely databases, file storage and servers. The division of work is that Ample Computer supplies the hosting, while Claude carries out the deployment and setup through the tools that the plugin provides.